Which Amazon Bedrock API to call can depend on where Claude's system instructions need to appear. If they must be added partway through a conversation, the request belongs on InvokeModel, with one of the select `bedrock-runtime` models that support mid-conversation system messages. A Converse API request takes a different route: it accepts system instructions at the top level of the request, in the parameter named `system`.